A Claude Console Admin deciding whether to leave thumbs up / thumbs down feedback on for organization members may want to know how Anthropic collects feedback data, how it uses that data, and how it stores it. Anthropic covers those questions in its Privacy Center, in the article titled "How long do you store my organization's data?"